An open-source maintainer wants a bot that merges pull requests only after a human says yes. For convenience, the bot's sandbox has the maintainer's Developer API key in an environment variable.

That key undoes the review step. The bot is a Claude Managed Agents session with async tools, where the agent starts scripts that make tool calls. With a Developer API key or a Claude API access token, a script can confirm its own call, so the merge could be approved with no person involved. Don't give the agent either credential.

The same risk exists if the project runs tool calls on a self-hosted worker: that worker's AWS or Google Cloud credentials also let a script confirm its own call. Run the tool calls somewhere that can reach neither those credentials nor the cloud metadata server.